**When the capacity request button is replaced or the form fails**

A developer maintaining a warehouse scheduling assistant wants more throughput. On the Claude Console **Rate limits** page, he finds **Contact sales** where a colleague at another company described a request button. The assistant runs on Claude Models on Google Cloud (Anthropic managed).

This is expected for some organizations. The **Request higher limits** form can't be used if the organization has any of these:

* HIPAA readiness enabled
* A zero data retention (ZDR) arrangement
* Customer-managed encryption keys (CMEK) turned on

In those cases the page shows **Contact sales**, or the form shows an error when the request is sent. The developer should contact the organization's Anthropic account representative or the sales team at `https://claude.com/contact-sales`. That route is also open to any other organization, including one that can use the form.